The type checker came back clean on a theater's program-notes generator, and the developer is ready to report that the newer Claude client needs no code changes. One detail undoes the result: the environment still has the old release installed.

`pyright` and `mypy` are useful for the 0.x to 1.x upgrade of `anthropic`, the Python SDK for the Claude API, but only once 1.x is installed. In that state they flag nearly all of the required edits, almost every one of which is mechanical.

Nearly all leaves a gap, so even a correct run does not replace a call-site inventory, meaning a list of affected lines built by searching the code for signals such as `with_raw_response` or `completions.create`. The developer builds that list, installs 1.x, runs `pyright` or `mypy` again, and uses the output to cross-check the list.